**Runbook: repointing the Kubernetes dispatcher in self-hosted Claude Managed Agents**

On Kubernetes, self-hosted Claude Managed Agents uses a dispatcher to manage sandboxes, and the dispatcher's `ANTHROPIC_BASE_URL` setting holds the address of your server. An upgrade from release 0.16.0 or earlier may call for a different proxy or a different address when traffic passes through a proxy, firewall, or model gateway.

**Warning:** The dispatcher can delete sessions' files if its proxy or `ANTHROPIC_BASE_URL` changes while it runs. Stop it before you touch either one.

1. **Stop the dispatcher and its sandboxes.** Carry out the "Stop running work" procedure up to and including step 3. Your servers stay up.
2. **Prove the new route.** Set up the new proxy or address, then read a session through it. A `200` response is the condition for going on. Any other result means you stay on this step.
3. **Record and apply the settings.** Put any dispatcher settings into the sandbox values files of both releases, old and new. Apply them with the chart of the release that is running, and resolve a `.spec.replicas` conflict if one comes up.
4. **Bring the dispatchers back.** Once the settings have applied, run this command for each environment, changing the namespace and nothing else:

   ```bash
   kubectl -n cma scale deployment cma-dispatcher --replicas=1
   ```

5. **Resume work.** Start your own workers and your clients again.

Step 3 departs from the usual upgrade rule. Most preparation changes settings only in the new release's files, but dispatcher settings go into the files of both releases.